**Two teams here use Claude through Google Cloud, and they disagree about whether `server-side-fallback-2026-06-01` is valid for fallback credit. Who's correct?**

Possibly both, because the answer depends on who manages the offering. Ask each team which one it uses.

Claude Models on Google Cloud (Anthropic managed) has the Claude API's four beta headers: `fallback-credit-2026-07-01`, `server-side-fallback-2026-07-01`, `fallback-credit-2026-06-01` and `server-side-fallback-2026-06-01`. The disputed header is valid there.

Claude Models on Google Cloud (Google managed) has the same pair as Amazon Bedrock, `fallback-credit-2026-07-01` or `fallback-credit-2026-06-01`, so the disputed header isn't listed for it.

Fallback credit is in beta on both offerings and lowers the cost of retrying a refused request on another model. Teams that share retry code can send `fallback-credit-2026-07-01` to either.